A junior penetration tester has a polished write-up on her screen, largely produced by an AI model, and is about to send it to a library's maintainers. She has a nagging doubt about whether she really grasps the problem or has only been nodding along with the text.

Anthropic offers a quick self-check in "Preparing your security program for AI-accelerated offense": before sending a vulnerability report, close the editor and explain the bug from memory. If the reporter cannot describe what goes wrong without referring back to the model output, Anthropic says they do not understand the bug well enough to report it. The tester shuts the window and tries to say aloud what fails. If she gets stuck, she goes back to studying the code and holds the report until she can explain it unaided.